**Q: I'm a new tenant admin on Claude for Government. When I start adding a connector, it asks me to pick "May set their own value" or "Must use this value." What am I deciding?**

You are deciding how much control organizations have over connectors, the links between Claude and external MCP servers. The choice comes first when you add a connector on the tenant Config page. **Must use this value** stops organizations and groups from adding connectors or replacing yours. That restriction covers new connectors of their own as well as same-named replacements of the tenant's entry. Pick **May set their own value** if organizations should keep the ability to add connectors or replace the one you define.